When accuracy matters most in counting Zoom Video SDK minutes, the Zoom plugin for Claude points developers to Zoom's own built-in analytics. Its "Minutes Calculation for Billing" guide, in the anthropics/knowledge-work-plugins repository, calls that approach the most accurate and recommends it, placing it first, ahead of real-time webhook tracking as Method 2. The recommended approach is the Session Quality API.